`advisorModel` is a Claude Code setting that picks which model answers when Claude asks the advisor tool. Its scope is any settings file: user (`~/.claude/settings.json`), project (`.claude/settings.json`), local (`.claude/settings.local.json`) or the managed settings an organization deploys. One warning applies to this key: the advisor is deprecated, and it turns off starting in January 2027.